URL navigation governance is the Zoom Virtual Agent scenario about where links open, as described by the virtual-agent skill in the Zoom plugin, a partner-built Claude plugin in anthropics/knowledge-work-plugins. The skill recommends opening trusted links inside the app and sending external links to the system browser when policy requires it. It also says two cases should be handled explicitly:

```
target="_blank"
window.open
```